**Cursor pagination in the Claude Enterprise Admin API**

Pagination in the Claude Enterprise Admin API (public beta, Enterprise plans with usage credits enabled) applies to `GET /v1/organizations/spend_limits/effective` and `GET /v1/organizations/spend_limit_increase_requests`. The first request returns up to `limit` rows and a `next_page` cursor. Send that cursor unchanged as the `page` parameter, and repeat until `next_page` is null. The cursor is opaque, so don't parse, modify or construct it. It is also bound to the filters that issued it: changing `user_ids[]`, `status[]` or `actor_ids[]` and reusing it returns a 400, "cursor does not match current query parameters". Start again from the first page in that case.